**A reader's guide to four numbers in the Juno case study**

Anthropic's case study of Juno, an AI health assistant for chronic illness whose agents run on Claude, contains several kinds of figures. Quoting them correctly means keeping track of what each one describes.

1. **"Half."** This describes Juno's users: half of them manage more than three conditions at once. It is a statement about the app's user base, not about people with chronic illness in general.

2. **"3 to 4%."** This is a product result. When Juno moved from Claude Sonnet to Claude Opus, conversion on the first conversation rose by that amount, as new users got to a moment of value sooner. The figure applies to the first conversation.

3. **"7.6 years."** This comes from studies, not from Juno's usage data. It is the average time to reach a correct diagnosis for a rare condition in the U.S. The same findings describe visits to as many as eight physicians and two to three misdiagnoses on the way there.

4. **"A page."** This is the length of the output on which Juno's diagnosis goal rests. The company wants to shorten the path to diagnosis by structuring a long medical history, lab results and daily conversation into something that a doctor can read in a page.

The first two items report on Juno's users and product, the third is outside research, and the fourth belongs to a goal.